Anyone looking for the place to start a Claude Pro subscription in Claude for iOS should open Settings, reached from the side menu through the gear, initials or photo at the bottom left. The button to tap on that screen is "Upgrade," and it sits on the card titled "Get more Claude."